Amara leads a market-analysis team and is writing a handover note about its research agent on Amazon Bedrock. The note has to say whether searching the web is switched on, which sites are allowed or blocked, and which place the results are tailored to.

One block covers all of it. The Anthropic Terraform provider's `anthropic_beta_bedrock_agent` data source retrieves a Managed Agents agent by its required `agent_id`, and `tools.agent_toolset_20260401.configs.web_search` exposes five attributes:

- `allowed_domains`, a list of strings.
- `blocked_domains`, also a list of strings.
- `enabled`, a boolean.
- `permission_policy`, the permission policy for tool execution.
- `user_location`, the approximate user location for search result localization.

All five are read-only, so Amara can copy the values into her note but cannot change them through this data source.

```hcl
data "anthropic_beta_bedrock_agent" "research" {
  agent_id = var.agent_id
}
```